**Q: Beyond workshops, how do we give ongoing Claude Cowork help and see which teams are falling behind on training?**

Two structured programs cover those needs. For ongoing help, run office hours: weekly or biweekly drop-in sessions where users bring real work and get hands-on help with Claude Cowork from champions, the enthusiastic adopters selected in each department.

For visibility, use LMS integration. Package your Claude Cowork training into trackable courses in your learning management system, which lets you monitor completion rates across departments and identify teams that need additional support. Both programs complement the All-Staff 101 workshops and department-level sessions, and all of them aim to build the habit of delegating a task and coming back to finished work.